An IT administrator at a university is about to tidy up by shelving old items in the school's Anthropic organization. Before he starts, he wants to know which failure labels to watch for if a running agent stops afterward.

The Anthropic Terraform provider's `anthropic_beta_deployment` data source reports a failed run's error at `paused_reason.error.error` when a deployment, meaning a configured instance of an agent, is paused for an error. Of the 14 variants there, five are "archived" errors: `agent_archived_error`, `environment_archived_error`, `memory_store_archived_error`, `vault_archived_error` and `workspace_archived_error`. Their names cover an agent, an environment, a memory store, a vault and a workspace. After the cleanup, he reads each deployment by its `deployment_id`, checks whether `status` is `paused`, and looks under `paused_reason.error.error` for any of those five names.